**Briefing: what `data-consolidate` takes from the plant profile**

*Subject.* `data-consolidate` is a skill in Anthropic's Claude for Manufacturing plugin that pulls and joins a plant's data. Four parts of the recorded ERP scope govern its runs.

*Scoping pulls.* Every pull is limited by three user-confirmed answers: the subsidiary (if the account has several), this plant's locations by name or ID, and its parts by item class, prefix or list. Onboarding may propose an answer from what it saw, for example *"10 items start `PN-`; are those your parts?"*, but a pattern alone is never accepted. With no scope recorded, the skill reports the gap *scope not set* rather than guessing.

*Work orders.* The profile says **ERP** when the `workorder` record type exists and returns this plant's work orders. It says **MES only** when the ERP holds none, as at plants that run production in their manufacturing execution system. In that case work order identity comes from the MES export, and the report reads *"work orders: MES only, per the plant profile"*, never hundreds of mismatches.

*Overlapping data.* With both a live ERP connector and an ERP export available, the skill checks key overlap before it joins them. Zero or low overlap prompts it to ask which is authoritative. The answer is stored per entity, so the question comes once.

*Approved normalizations.* These are rules that match a variant spelling to the right key. Onboarding does not ask for them; `data-consolidate` adds a row whenever the user approves a fix. The plugin's sample list:

```markdown
| Rule | Source spelling | Matches | Approved by | Date |
|---|---|---|---|---|
| format drift | `4471B` | `PN-4471-B` | J. Okafor | 2026-10-13 |
| leading zeros | `451` | `00451` | J. Okafor | 2026-10-13 |
```

Later runs, attended or overnight, apply the listed rules and no others.